**Where is the agent defined in the Docker self-hosted sandbox demo in anthropics/claude-quickstarts, and which model does it run?**

The demo lives in `managed-agents/self-hosted-sandboxes/docker`, and its agent is a single Markdown file, `agents/sandbox-demo.md`. The YAML frontmatter at the top of that file sets the agent's name, description and model:

```yaml
name: Self-hosted sandbox demo
description: A general assistant whose tools run in a Docker container you host
model: claude-opus-5-5
```

So the agent is called "Self-hosted sandbox demo" and uses `claude-opus-5-5`. The description matches how the demo works: managed-agent sessions run on hardware you control, and each session's tools execute in a short-lived Docker container on your host.